An engineer at a game studio hosts a build-log agent on self-hosted Claude Managed Agents. He pinged one sandbox pod (where agent commands run) from another on his Kubernetes cluster and got a reply, which means code there could send data out in pings.

The fix is a pair of firewall rules. Run them on every sandbox node, and set each node to run them at every boot:

```bash
iptables -w -t mangle -I PREROUTING 1 -i veth+ -p icmp --icmp-type echo-request -j DROP
ip6tables -w -t mangle -I PREROUTING 1 -i veth+ -p ipv6-icmp --icmpv6-type echo-request -j DROP
```

Adjust the interface first. `ip link` shows the prefix of the pods' interfaces, which replaces `veth`. When those interfaces have a `master`, such as `cni0` on k3s, that name replaces the whole `veth+`. Finally, repeat the ping and look for `100% packet loss`.